# `compaction` or `context_management`: questions and answers

*What are the two options?* The beta Messages API (`POST /v1/messages`) offers two parameters for long conversations, and one request cannot combine them. `compaction`, with `type: "summarize"`, turns the call into a summarization of `messages`. `context_management` holds an `edits` array that governs how Claude manages context across multiple requests.

*When does `compaction` fit?* Choose it when your code decides the moment to summarize. The response contains only a `compaction` block with `stop_reason` `"compaction"`, and subsequent requests send that block first in `messages` instead of the summarized messages.

*Can I steer that summary?* Yes. `instructions`, up to 16384 characters, takes the place of the server's default summarization prompt for that request. Sending an empty or whitespace-only string is the same as sending none.

*When does `context_management` fit?* Choose it to clear particular material, or to compact automatically. The edit types are `clear_tool_uses_20250919`, `clear_thinking_20251015` and `compact_20260112`; the last compacts older context once its trigger threshold is reached.

*I only want old thinking blocks gone. Which edit does that?* Use `clear_thinking_20251015`, which keeps thinking blocks for the most recent assistant turns and strips them from older ones:

```json
{"type": "clear_thinking_20251015", "keep": {"type": "thinking_turns", "value": 3}}
```

`keep` also accepts `"all"`.

*Will token counting show the compacted size?* No. `POST /v1/messages/count_tokens` accepts the `compaction` parameter without applying it and counts the conversation in `messages` as you sent it.